**Q: For a plain version upgrade with the code-modernization plugin, I can skip the business-rule extraction step, correct?**

Correct. A version move keeps your code, so in Anthropic's code-modernization plugin for Claude Code it can skip both `extract-rules` (which writes business rules as Given/When/Then cards) and `review` (where a person confirms or corrects the rules that look wrong). The sequence `preflight`, `assess`, `uplift`, `verify` is a complete path. On a large system, adding `map` and `brief` gives you the unit order and an approved phased plan.

One check can change the route. The delta catalog lists what the newer version breaks that your code actually uses. If it shows that the "uplift" would rewrite most of the code, the command says so and points you to `transform`.